# Briefing for Accountants: Flags Raised by tax-season-organizer

A client who uses Anthropic's Small Business plugin may bring output from its tax-season-organizer skill, which prepares quarterly estimates and year-end contractor lists for US federal tax. The plugin states that it does not provide tax advice. The skill directs Claude to surface several matters for the accountant instead of settling them.

**Contractors paid through PayPal or Stripe.** The skill's connector query guide says that PayPal issues its own 1099-K to any recipient of USD 600 or more in goods and services payments. It says the same of Stripe for contractors above the threshold. The output flags these cases, and the accountant decides whether the processor's 1099-K is enough or the business also has to issue a 1099-NEC.

**The 1099-K addressed to the business.** This is a separate matter. According to the guide, Square, like PayPal and Stripe, sends a 1099-K to the business itself for card receipts above the threshold. That form reports the business's own income and concerns no contractor. It is noted so that gross receipts on the return can be reconciled to the processors.

**Expenses lacking receipts.** When Expensify is connected, Claude is told to use its read-only search for category-grouped totals on the deduction side, and to report how many expenses have no receipt attached and what they add up to. Each one is a deduction that may not hold. Expensify is not used for the 1099 list, as it lacks suitable contractor payee detail.

**The basis of the estimate.** For MYOB clients, the financial-year dates are resolved once, before the profit and loss pull, and then reused. "Last quarter" and "FYTD" (financial year to date) refer to the financial year unless the owner says otherwise. Where that year differs from the calendar year, the output should state which basis applies.